`count_tokens` is the Claude API endpoint to pick over `tiktoken`, `gpt-tokenizer` and comparable tokenizers whenever the target is a Claude model. Any estimate from those tools is wrong for Claude. The endpoint, `POST /v1/messages/count_tokens`, instead gives an accurate count against a Claude model. Its counts are model-specific, which means the request names the same model ID that inference will use, for example `claude-opus-5-6`.